To reach Claude from any Slack channel while leaving ongoing conversations undisturbed, a user clicks the Claude icon found in Slack's AI assistant header. Anthropic described this route on October 1, 2025, as part of Claude in Slack, its integration that brings Claude into a Slack workspace. The view that the click opens is called the AI assistant panel.